# How to ask the Claude API a question about a local PDF and get citations

The citations feature of the Claude API lets Claude point to the passages of a document that support its answer. It is supported on all current Claude models. This how-to uses the Anthropic Python SDK with `claude-sonnet-5-5`.

**Step 1: encode the file.** Open the PDF in binary mode (`"rb"`), base64-encode the bytes, and call `.decode()` so that the result is a string.

**Step 2: build the user message.** Its content holds a document block first and a text block with the question second. The document block has a `base64` source with the media type `application/pdf`, a `title`, and `"citations": {"enabled": True}`.

```python
import base64
import os
import anthropic

client = anthropic.Anthropic(api_key=os.environ.get("ANTHROPIC_API_KEY"))
MODEL = "claude-sonnet-5-5"
pdf_path = "data/Amazon-com-Inc-2023-Shareholder-Letter.pdf"

with open(pdf_path, "rb") as f:
    pdf_data = base64.b64encode(f.read()).decode()

response = client.messages.create(
    model=MODEL,
    max_tokens=2048,
    messages=[
        {
            "role": "user",
            "content": [
                {
                    "type": "document",
                    "source": {"type": "base64", "media_type": "application/pdf", "data": pdf_data},
                    "title": "Amazon 2023 Shareholder Letter",
                    "citations": {"enabled": True},
                },
                {
                    "type": "text",
                    "text": "What was Amazon's total revenue in 2023 and how much did it grow year-over-year?",
                },
            ],
        }
    ],
)
```

**Step 3: read the answer block by block.** With citations enabled, `response.content` holds several text blocks instead of one. A block that states a claim supported by the PDF carries a `citations` array. A block of connecting words, such as "According to the letter, ", arrives without citations.

**Step 4: read each citation.** A citation to a PDF has the type `page_location`. Its `cited_text` is the passage quoted from the PDF, `document_title` repeats the title you set in step 2, and `start_page_number` and `end_page_number` give the page range.